**Q: Sent `drop_block` once to Claude Opus 5.6, then the 400 returned on the following turn. What's missing?**

The setting has to be on every remaining request of the conversation. It makes the API drop thinking blocks that fail the prefix check, which verifies that the `system` prompt, `tools`, and earlier messages are unchanged. Each request needs two parts. One is the beta header `anthropic-beta: thinking-binding-controls-2026-08-01`. The other is `block_binding`, placed inside `thinking` beside any `display` setting:

```json
{
  "thinking": {
    "type": "adaptive",
    "block_binding": { "prefix_mismatch_behavior": "drop_block" }
  }
}
```

Those requests succeed without the reasoning in the dropped blocks. Since dropping blocks can raise output tokens, use `"drop_block"` as a stopgap only.